A developer who gives Claude several tools through the Claude API may receive a response containing two, three or more `tool_use` blocks in the same assistant turn, without having asked for that. Each block is a separate tool call, and the response ends with `stop_reason` set to `tool_use`. Multiple calls in one response are the default, and the feature is named parallel tool use.